A plant-care app lets people type questions like "Why are my fern's leaves browning?" into a running agent session. The developer's first attempt posts a bare string, but a session expects structured events.

Claude Managed Agents (beta, header `anthropic-beta: managed-agents-2026-04-01`) takes input through SendEvents, exposed in the Python and TypeScript SDKs as `client.beta.sessions.events.send`. The request body has one top-level key, `events`, whose value is an array. The person's words go in an event of type `user.message`, and its `content` is itself an array of blocks, here a single `text` block:

```json
{
  "events": [
    {
      "type": "user.message",
      "content": [
        { "type": "text", "text": "Why are my fern's leaves browning?" }
      ]
    }
  ]
}
```

Even one message sits inside the `events` array. The SDK adds the beta header to session calls automatically.